Users of an order-tracking assistant built on Claude Opus 5.6 might wait through several tool calls. The product team wants a short status line during that wait and does not want the model's reasoning shown. Interleaved thinking, the thinking that happens between tool calls, is reasoning, so surfacing it is the wrong fit here. The Claude Platform feature that matches this need is progress updates.